**Q: I store conversation history in my own database and like to tidy up fields before saving them. With Claude API compaction blocks, what should I do with `encrypted_content` and `signature`?**

Keep both values exactly as you received them. In the Claude API's beta Messages API (`POST /v1/messages`), a `compaction` block is a summary that stands in for the messages it summarizes, and these two fields are to be sent back verbatim with the block.

The `encrypted_content` field, a string or null, is opaque metadata from prior compaction. The `signature` field, an optional string or null, is a signature over the summary, and blocks carry it under the compact-2026-09-04 beta. Exclude both fields from any trimming or rewriting step, so that what you send later matches what the API returned.